**Q: Fetch the deployment's keys from a URL or paste them in? What upkeep does each need when verifying grants from self-hosted Claude Managed Agents?**

Both are possible, and both start the same way: as the authorization server's administrator, you get the deployment's issuer URL and the key set at its `jwks_uri` from the operator, then trust both for workload authorization grants (the signed JWTs traded for access tokens).

- **Fetched:** keep the key set for 5 minutes at most.
- **Pasted:** replace it at once with each whole new set. If you registered a client for the deployment, replace the key set in that client too.